**Q: Is there a quicker way to point Claude Code at files in VS Code? Typing @ and searching drags in my big workspace.**

Claude Code 2.1.327 brought two improvements to the VS Code extension. The Explorer's right-click menu gained "Claude Code: Add to Chat". Select files or folders, choose that item, and they are @-mentioned in the chat.

File search for @-mentions also became faster in large workspaces, on the condition that `rg` is on your `PATH`. Results now rank much as they do in the terminal. The search has less tolerance for typos, so spell file names more carefully than before.